**ngrok's request inspector**

The request inspector is a local web UI that ngrok provides alongside its HTTPS tunnel. It shows all HTTP requests to the tunnel, including the headers and bodies of both requests and responses, and it can replay failed requests. The Zoom Apps SDK Debugging Guide in the Zoom plugin for Claude calls it "invaluable for debugging OAuth redirects and API calls."